Once a Python function can return an Idira Secure Workload Access (SWA) JWT-SVID (a short-lived identity token) as a string, it has to be attached to the Claude API client together with the federation rule, organization, service account, and workspace IDs. Pass the function itself, without calling it, so the Anthropic Python SDK can invoke it for Workload Identity Federation. The object that bundles these values for the client's `credentials` argument is `WorkloadIdentityCredentials`.

```python
import os
import anthropic
from anthropic import WorkloadIdentityCredentials
from spiffe import JwtSource  # pip install spiffe

jwt_source = JwtSource()  # uses SPIFFE_ENDPOINT_SOCKET


def fetch_jwt_svid() -> str:
    svid = jwt_source.fetch_svid(audience={"https://api.anthropic.com"})
    return svid.token


creds = WorkloadIdentityCredentials(
    identity_token_provider=fetch_jwt_svid,
    federation_rule_id=os.environ["ANTHROPIC_FEDERATION_RULE_ID"],
    organization_id=os.environ["ANTHROPIC_ORGANIZATION_ID"],
    service_account_id=os.environ["ANTHROPIC_SERVICE_ACCOUNT_ID"],
    workspace_id=os.environ.get("ANTHROPIC_WORKSPACE_ID"),
)
client = anthropic.Anthropic(credentials=creds)
```